A setup token or other key that was stored by mistake as an MCP tunnel's connect token doesn't become invalid on its own in Claude Enterprise. It should be revoked, but only after a check for other uses, as anything relying on it loses access. The tunnel client itself needs a replacement connect token, once you've viewed the token's status on the tunnel's page. These steps answer the client log error `HTTP 401 Unauthorized`.